**Q: Looking at the subgroup plan that Anthropic's clinical-trial-protocol skill describes, it seems there's no correction for testing many groups at once. Am I reading that right? And how are the results shown?**

You are reading it right. In this skill from the anthropics/healthcare repository, subgroup analyses are not adjusted for multiplicity, the testing of multiple subgroups, so they carry a risk of false positives and call for cautious interpretation.

Results appear in forest plots. Each subgroup's treatment effect estimate, whether a mean difference, odds ratio (OR) or hazard ratio (HR), is shown with its 95% confidence interval (CI) beside the overall effect, which allows a visual assessment of consistency. The findings are reported with the exploratory analyses, clearly labeled as exploratory, with limitations acknowledged.